**What an amber arrow means in a mentoring program's causal chain**

An amber arrow signals a link supported more by assumption than by data, and the legend that comes with it separates weak assumptions from stronger evidence. Follow-up buttons carry the analysis further by asking what would break a link and what should be measured. These elements appear in the theory-of-change diagram that Claude draws in chat for Claude Academy's youth mentoring example, where boxes such as consistent meetings, trusting relationship and on-track behavior lead to graduation.